Sandboxing in Claude Code, Anthropic claimed in its October 8, 2025 article, "ensures that even a successful prompt injection is fully isolated, and cannot impact overall user security." Anthropic gave two consequences: a compromised Claude Code can't steal the user's SSH keys, and it can't phone home to an attacker's server. The sandbox in question combines filesystem isolation (limits on directories) with network isolation (limits on servers).